A team lead wants to rename a Claude Workspace, give it a purple color in the Anthropic Console and label it as production, all from her terminal. One call to the Claude API's beta Update Workspace endpoint (`POST /v1/organizations/workspaces/{workspace_id}`) sets all three:

```bash
curl https://api.anthropic.com/v1/organizations/workspaces/$WORKSPACE_ID \
    -H 'Content-Type: application/json' \
    -H 'anthropic-version: 2026-10-21' \
    -H "Authorization: Bearer $ANTHROPIC_API_KEY" \
    -d '{
          "display_color": "#6C5BB9",
          "name": "Workspace Name",
          "tags": {"env": "prod", "team": "platform"}
        }'
```

`display_color` is a hex color code, `name` takes 1 to 255 characters, and tag keys may not begin with `anthropic`. The body can also carry `external_key_id` (an `ekey_` ID for a customer-managed encryption key configuration) and `user_profile_id` (a `uprof_` ID). She leaves both out of a routine rename, because neither can be replaced or removed once set.